**Comparing coverage before picking a Claude Platform tracing method**

*My manager wants a short recommendation by Friday: SDK tracing or API tracing for our Claude Platform app. Is there one place that puts them side by side?*

The OpenTelemetry overview does that: `https://platform.claude.com/docs/en/manage-claude/opentelemetry.md`. It sets out what SDK tracing covers and what API tracing covers, which is the core of your comparison. Several other parts of the page can support the recommendation. Example traces show what the output looks like, content modes and limits are explained, and the token counting rules are spelled out. Match the coverage of each method against what your team needs to see in its traces.